**Q: I was planning to use an agent-type hook to approve or reject permission requests in Claude Code. That works on `PermissionRequest`, correct?**

No. Claude Code 2.1.280 changed `PermissionRequest` hooks so that an agent-type hook no longer runs there. Anthropic's changelog gives the reason: an agent hook's answer could never allow or deny the request, so it couldn't have made the decision you want even before the change. As of 2.1.280, an agent-type hook on that event shows an error pointing to command or http hooks. Those are the two hook types to look at for your `PermissionRequest` logic.